**Claude Tag rule events in the Activity Feed can be about a domain entry or a Bundle credential. Which field gives me the ID of the thing that changed?**

It depends on the subject and the event:

* **Domain entry:** every `ccr_agent_proxy_rule_` event carries the entry's `id` in `rule_id`, and `injected_credential_id` stays unset.
* **Credential, rule created or updated:** `ccr_agent_proxy_rule_created` and `ccr_agent_proxy_rule_updated` carry the credential's `id` in `injected_credential_id`.
* **Credential deleted with the API:** `ccr_agent_proxy_rule_deleted` carries the credential's `id` in `cascade_trigger_credential_id`.

That last field is specified for deletions made through the Claude Tag API, which is in beta and limited to Claude Enterprise organizations.